HIPAA readiness on the Claude API is enforced at the organization level. Once it is enabled, it applies to the organization as a whole and not to selected parts of its traffic. A company that needs HIPAA-ready access for protected health information (PHI) and also needs general-purpose API access should keep the two apart, using one organization for the HIPAA-ready work and a separate organization for the general-purpose work.